**Q: We already accepted the Enterprise Frontier Safeguards terms. Does that cover ZDR for customers who apply through us?**

No, the Enterprise Frontier Safeguards terms don't replace the ones you need. For end customers who apply to Anthropic for zero data retention (ZDR) on Claude Platform, have your admin accept the **Platform Zero Data Retention terms** in the Verification Portal. Ask your account team if those terms don't show. After acceptance, check that access is on. Leave each end customer's traffic where it is at that point: you move a customer's requests to the ZDR workspace only in the final step, after Anthropic has approved that customer.